Pressing Ctrl+C in a terminal chat with a Claude Managed Agents agent closes only the chat: the session behind it continues to run. This terminal chat view is how you talk to an agent in the self-hosted quickstart. To open it for a session whose ID is stored in the shell variable `SESSION_ID`, use an interactive terminal and the `ant` CLI command `ant beta:sessions connect`:

```bash
ant beta:sessions connect "$SESSION_ID"
```